**True or False: Agents in the Anthropic Terraform Provider**

Test each statement about managing Claude Managed Agents through the Anthropic Terraform provider, then read the explanation.

**1. "Resource arguments are frozen, so the lock file can stay out of version control."** False. The provider is in beta, and resource types as well as their arguments can change while it is. Committing the Terraform lock file puts the timing of those changes in your hands.

**2. "Adjusting an agent's description creates a new version."** True. An `anthropic_beta_agent` combines a model, a system prompt and tools through arguments such as `name`, `description`, `model = { id = "claude-opus-5-6" }`, `system` and `tools`. Every change publishes a new version on the server, and the exported `version` attribute is there for pinning.

**3. "Web search and web fetch ignore the environment's network rules."** False. An environment is the container where an agent's tools run, and its limited networking covers these two tools as well. When no `allowed_hosts` are set, they return no pages or search results. The provider's quickstart agent switches them off for that reason:

```hcl
tools = [
  {
    agent_toolset_20260401 = {
      configs = [
        { web_search = { enabled = false } },
        { web_fetch = { enabled = false } },
      ]
    }
  },
]
```

**4. "`terraform destroy` deletes agents and environments alike."** False. After deletion protection, which is on by default, has been turned off, the command deletes an `anthropic_beta_environment` but archives an `anthropic_beta_agent`.